# Worked example: bridging Q4 budget revenue to Q4 actual revenue

Anthropic's finance plugin, published in the knowledge-work-plugins repository, includes a variance-analysis skill that illustrates waterfalls with a Q4 revenue case. A waterfall, also called a bridge, shows how one value turns into another through positive and negative contributors. It has a starting value, a list of signed drivers and an ending value.

Here the start is Q4 Budget Revenue of $10,000K and the end is Q4 Actual Revenue of $10,550K. With no charting tool available, the skill has Claude write the waterfall as text: the budget at the top, one line per driver tagged [+] or [-] with its signed amount, the actual at the bottom, and a closing line that reads `Net Variance: +$550K (+5.5% favorable)`.

A bridge reconciliation table complements the waterfall:

| Driver | Amount | % of Variance | Cumulative |
|---|---|---|---|
| Volume growth | +$800K | 145% | +$800K |
| Expansion revenue | +$400K | 73% | +$1,200K |
| Price reductions | -$200K | -36% | +$1,000K |
| Churn / contraction | -$350K | -64% | +$650K |
| FX tailwind | +$50K | 9% | +$700K |
| Timing (deal slippage) | -$150K | -27% | +$550K |
| **Total variance** | **+$550K** | **100%** | |

Volume growth shows 145% because negative drivers offset part of it; a single driver can exceed 100% when offsetting items exist. The check holds: $10,000K plus the drivers' $550K equals $10,550K.

The six drivers fit the skill's limit of 5-8, with smaller items aggregated into "Other". Its remaining practices are to order drivers from largest positive to largest negative (or in logical business sequence), verify the reconciliation, use green for favorable and red for unfavorable in visual charts, label each bar with an amount and brief description, and add a "Total Variance" summary bar. The skill offers no financial advice, so qualified financial professionals should review such analyses before reporting.